The `organization_id` query parameter of Download Plugin Version Archive, in Anthropic's Plugins API for Claude Enterprise organizations, lets certain keys read a child organization instead of the one the key was created in. It works this way for a `read:org_audit` or `read:compliance_org_data` key created for all of a parent organization's linked organizations. Such a key can download plugin archives, including those from members' personal marketplaces, in any organization under that parent that has access to the Plugins API. The value is the child's UUID or its `org_`-prefixed ID.